# Questions and answers: what changes between channels and DMs in Claude Tag

Claude Tag places Claude in a team workspace, where you can talk to it in a direct message (DM), a private channel or a public channel.

**Does Claude need a particular space to do its basic work?**
No. The basics are available in every space, whether channel or DM.

**Then what actually varies?**
Three things vary by location: the other people involved in the work, the tools Claude is able to use, and the place where Claude stores what it learns.

**How do I find out what Claude can use where I am?**
Put the question to Claude in that channel or DM: "what can you access from here?"

**If a colleague connected a tool to our channel, do I have to set it up again?**
You do not. Setup in a channel happens once. Connected tools, the channel's instructions and its routines function for all members. Every such addition shortens the next request and improves what comes back.

**Does the location affect anyone besides me?**
It decides who else gains from the exchange. Ask in a public channel and your colleagues can read Claude's reply, with no need to raise the question a second time. Ask in a DM and you are the only one who has the answer.